Alerts for two events on an Indian Railways booking, movement in the waitlist and preparation of the chart, are available to Claude users who track their PNR (the booking's reference number). A PNR can also simply be checked. Someone who wants to know when a train arrives at a particular station can set a watch on that train. These checking, tracking and watching features belong to the RailCore connector.